**Which External Storage can be erased in one call**

Three kinds of External Storage go away on the first delete request in the Claude API: storage still pending configuration, storage that is available, and active storage that was never attached. One exception overrides all three, which is a listing in an Enterprise Frontier Safeguards workspace policy. For listed storage, and for storage in any other state, the response is an HTTP 400 whose message gives the next step. These rules belong to the beta Delete External Storage endpoint, `DELETE /v1/organizations/external_storage/{external_storage_id}`.